**We're on Google Cloud. Is Claude Managed Agents an option for us?**

Yes, through Claude Models on Google Cloud (Anthropic managed). Google Cloud has two Claude offerings, and the Anthropic managed one is where Claude Managed Agents is available; the Google managed one is not among the listed platforms. Claude Managed Agents is the managed agent infrastructure that runs agent sessions in cloud sandboxes. The full list of places that offer it is the first-party Claude API, Amazon Bedrock, Claude Platform on AWS, and Claude Models on Google Cloud (Anthropic managed). The Agents, Sessions, and Environments APIs behind it are in beta. The Features overview compares feature availability across platforms.